Three department heads at a sewing machine manufacturer each propose a different flat list of support tags, and the developer building the sorter needs a structure they can all react to.

Anthropic offers an example taxonomy for ticket routing with Claude. It has two levels: twelve user intent categories, each with three or four subcategories. The twelve are technical issue, account management, product information, user guidance, feedback, order-related, service request, security concerns, compliance and legal, emergency support, training and education, and integration and API.

Mapping real messages shows how the levels work. A customer locked out of the pattern library needs a password reset, which sits under account management alongside billing inquiries. Embroidery software that crashes or lags is a software bug or performance problem under technical issue. Sending back the wrong model is returns and exchanges under order-related. The list is an example, which the developer can adapt.